Priya manages IT for a logistics company on the Enterprise plan. A developer asks her whether Claude can now operate desktop apps during coding sessions, and whether the whole company has access yet.

Her answer comes from the Claude changelog entry dated December 4, 2026, in which Anthropic announced that computer use in Claude Code was in beta on Team and Enterprise plans. Computer use is the feature that lets a user direct Claude to click and type in desktop apps the user approves. Anthropic described the beta as rolling out gradually to eligible Team and Enterprise organizations. Priya therefore tells the developer that the company is on one of the two plans named, but that a gradual rollout limited to eligible organizations does not guarantee access on the announcement date. She adds that the feature is off by default.